Before approving a new coding aid, a healthcare IT lead wants to know where its answers come from and what each record contains. For Claude's ICD-10 connector, the data sits on the provider side: the connector accesses a locally stored database of the 2026 ICD-10-CM and ICD-10-PCS code sets published by CMS and CDC/NCHS (the CDC's National Center for Health Statistics). That database includes the code structure, meaning chapter, category and subcategory. It also holds short and long descriptions and HIPAA transaction validity flags. He can see this data directly by connecting ICD-10 Codes and asking Claude to look up a code such as E11.65, since the `lookup_code` tool returns both descriptions and the validity status.